**If I run a long document through Unstructured Transform, does the whole output get dumped into my chat with Claude?**

No. The Unstructured Transform plugin takes work as an asynchronous job, and it delivers results out of band, meaning outside the conversation itself, through a download link. According to its listing in the Claude marketplace, this design means that even large documents never overwhelm the conversation. One condition to keep in mind is that the download link is short-lived, so the results are best fetched soon after the link is issued.